The treasurer of a community theater approved a small monthly amount for a Claude API tool that drafts donor thank-you letters. The volunteer who built it wants a ceiling on cost and a heads-up before reaching it.

A workspace spend limit caps monthly spending for one workspace, the section of the organization where the tool runs. In the Claude Console, open `platform.claude.com/spending/spend-limits`, select the workspace from the dropdown under **Workspace limits**, then click **Set limit** or **Adjust limit** next to **Monthly spend limit**.

For the warning, click **Add notification** or **Edit** next to **Email notifications** and choose an amount. These alerts are for organizations that Anthropic bills directly.

The default workspace has caveats. Its spend limit might not count or stop some usage, such as playground use, and it isn't available on Claude Models on Google Cloud (Anthropic managed) or Claude Platform on AWS.